**The import finished, but the project feels empty**

Rafael, a curriculum designer, imported his claude.ai history into Claude Desktop on 3P, the desktop app on his school network's cloud provider. His "Grade 8 Science" project appears, yet Claude ignores its instructions and can't see the lesson files.

Some follow-up steps remain after an import. Rafael opens each imported project and reviews and accepts its instructions, which don't take effect until he does. He then adds his files back, since uploads don't come over. To use a project's folder in Chat, he adds the folder to the project again. He also pastes in his saved memory and instructions and reconnects his connectors.

On the organization's cutoff date, the last day to access work in claude.ai, he runs the import once more. It picks up newer chats without creating duplicates.